A craft-brewery group keeps a hand-typed list of organization IDs in its reconciliation script and runs it whenever the server is idle. Some days it flags sign-offs as missing that turn up in the event store an hour later.

The Security posture check in the Compliance API has a fixed opening sequence that addresses both habits:

1. Wait until the day's daily re-read of the Activity Feed completes, so that late activities are already stored.
2. Call List organizations to get the `uuid` of each linked organization.
3. Call the Security posture endpoint once for each organization.
4. Keep a list of the organizations that return a 200, and save the `evaluated_at` of each one's first 200.

That saved `evaluated_at` marks the first run for the organization. Later decisions depend on it, such as whether a stored activity's `created_at` is later than the first run.